**Q: What goes in `previous_message_id` for Claude's cache diagnostics, especially on the very first call?**

Send `null` on the first request, then the previous response's `id` on each later one. The field lives in a `diagnostics` object that you include on every request. First request:

```json
"diagnostics": {"previous_message_id": null}
```

Later requests:

```json
"diagnostics": {"previous_message_id": "<previous response id>"}
```

The response has its own `diagnostics` object, which names where the two requests diverged, with no payload logging needed. That makes cache diagnostics the first choice for locating whatever breaks a Claude API prompt cache. Availability depends on the platform; where it is missing, fall back to diffing request payloads. Anthropic's Cache diagnostics page has the current shape.